A property management company wants Claude to pull tenant names and repair requests out of emails, and it already has a schema for those records in its OpenAPI spec. The developer pastes that schema into the request unchanged and gets a 400 error.

Structured outputs, the Claude API feature that makes Claude's response follow a JSON schema sent with the request, has its own schema rules. They cover four areas: supported JSON Schema features, property order, complexity limits, and schema compilation. The first is the one to check here, because unsupported features return a 400 error.

The developer removes those features, drops keywords outside JSON Schema such as OpenAPI's `nullable`, and sets `additionalProperties` to `false` on every object. The cleaned schema goes in `output_config.format`:

```json
"output_config": {
  "format": {
    "type": "json_schema",
    "schema": {
      "type": "object",
      "properties": {
        "tenant_name": {"type": "string"},
        "repair_request": {"type": "string"}
      },
      "required": ["tenant_name", "repair_request"],
      "additionalProperties": false
    }
  }
}
```